Tomás committed an `.mcp.json` file to his repository so that Claude could read the team's issue tracker. In his Claude project, though, threads say they have no tracker tools, and he has been pasting ticket text by hand.

Projects (public beta on Pro, Max, Ultra, Team and Enterprise) run each task in a thread, and a thread that runs as a cloud session doesn't load the MCP servers in a repository's `.mcp.json`. It also lacks MCP servers installed only on Tomás's machine.

Cloud threads get their MCP tools from connectors. A connector is an MCP server that you connect once to your claude.ai account at claude.ai/customize/connectors. Tomás connects the tracker's MCP server on that page, and the project's cloud threads get its tools from his account. A thread that is already running picks up the new connector after the next message he sends it.